A technical writer is organizing the files for an agent skill and has been studying the partner-built Zoom plugin for Claude as an example. Its OAuth folder contains a troubleshooting checklist, and he wonders whether every skill has to ship a file like that.

The checklist answers the question itself. The Zoom plugin's OAuth 5-Minute Preflight Runbook (`partner-built/zoom-plugin/skills/oauth/RUNBOOK.md` in anthropics/knowledge-work-plugins) states that the agent-skill standard entrypoint is `SKILL.md`. It describes itself as an operational convention that is recommended, and says that it is not a required skill file. It adds that `SKILL.md` also serves as a navigation convention for larger skill docs.

Going by that note, the writer treats `SKILL.md` as the entrypoint and, in a large skill, as the way readers navigate the docs. A runbook is a recommended addition that he may choose to include.